Role rules for the `messages` list in a Claude Messages API request come down to three points. The opening entry must have the role `user`. Entries with the same role may sit next to each other, and the API combines them into a single turn. Entries with `role: "system"` are allowed in the middle of a conversation, provided the model supports them, and they need no beta header.